An iPhone app developer is frustrated because his company's coding agent can only check its work on Linux machines, so mobile changes arrive untested. He wants to know whether anyone lets an agent build for both.

Spotify does. Niklas Gustavsson, Spotify's Chief Architect and VP of Engineering, said on Office Hours with Boris Cherny that one of the most important tools available to Honk, Spotify's agent built on the Claude Agent SDK, is verification. Honk can run CI (continuous integration) builds, and it can run them on both Linux and macOS. Gustavsson called macOS particularly important to Spotify because iOS development, for example, needs macOS builds. Asked whether this extends to opening the iOS simulator and having the model start the app, he said Honk can do those types of tests.